**Two key variables, one restore: which value goes where? Our self-hosted Claude Managed Agents server got a new encryption key after the backup that we're loading was taken, and I don't want to mix them up.**

The current key keeps the main slot, and the backup-era key goes in the retiring slot. Put both in the server's Kubernetes Secret or in its `.env` file before you start the server on the restored database:

```bash
CMA_STORE__CREDENTIALS_ENCRYPTION_KEY=<newest key>
CMA_STORE__CREDENTIALS_ENCRYPTION_KEYS_RETIRING=<key the server had at backup time>
```

Don't overwrite the main variable with the older key. The server needs the pair whenever the encryption key was rotated between the backup and the restore. Watch the spelling too: the first name ends in `KEY`, and the second ends in `KEYS_RETIRING`.